To run a sample Claude Tag gateway in a container, build the image, mount `config.yaml` read-only at `/app/config.yaml`, and pass each downstream credential as an environment variable with `-e`:

```bash
docker build -t claude-tag-gateway-sample .
docker run -p 8000:8000 \
  -v "$PWD/config.yaml:/app/config.yaml:ro" \
  -e EXAMPLE_API_TOKEN=... \
  claude-tag-gateway-sample
```

The `config.yaml` file starts as a copy of `config.example.yaml`, edited with real values. Without Docker, install `requirements-dev.txt` into a virtual environment and run `python -m uvicorn gateway.main:create_app --factory --port 8000`. Both methods come from the quickstart of `anthropics/claude-tag-wif-gateway-sample`.